**Do I need to register my schema somewhere so that Claude doesn't process it from scratch each time?**

*First project with structured outputs. I'm sending an identical schema with thousands of requests to Claude Haiku 5.5 and it feels wasteful.*

Keep sending it as you are, because the caching is automatic. For Claude Mythos Preview and models with a version number of 5.5 or lower, which covers Claude Haiku 5.5, the Claude API compiles your schema into a grammar on first use and caches the result. Later requests with the same schema are much faster.

The cached grammar lasts 24 hours from its last use, so steady traffic keeps it alive. Changing the schema's structure invalidates it, and so does changing the set of tools in a request that combines structured outputs with tool use.